"Claude for Nonprofits: An Admin's Guide to Data Handling and AI Policy" is an Anthropic webinar available on demand. Its intended viewer is the admin in charge of a nonprofit's Claude settings. The session sets out three aims for that person: to answer the question "how does Claude handle our data?" in writing, to put a one-page AI use policy in place, and to invite staff with confidence. The featured speaker is Maria Wang-Faulkner, Partner Success Manager, Beneficial Deployments at Anthropic.